**Why a private GitHub repository yields `valid: false` instead of an error**

A script that only watches for HTTP errors will miss several problems when validating a plugin marketplace for claude.ai. A GitHub repository that doesn't exist, a private one, and a branch or commit that isn't in the repository all come back as a report whose `valid` field is `false`. This report-rather-than-refuse behavior belongs to Validate Plugin Marketplace Repository (`POST /v1/organizations/plugin_marketplaces/validate_repository`) in the Plugins API for Claude Enterprise organizations, so callers need to read `valid`.